**Am I right that the `debug-plugins` skill in claude-tag-troubleshoot looks at things inside the container, like logs and mounts, to see why a plugin failed?**

You are. The `debug-plugins` skill is a step-by-step, in-container diagnostic in the claude-tag-troubleshoot plugin, which helps set up and debug @Claude, the agent backed by remote Claude Code sessions. It inspects three things: the mount directories, the launch command and the startup logs. From those it determines which of the plugins and skills you configured were loaded, which ones failed, and why they failed.